**Q: Before I build request logging to diff payloads and find our cache misses, does the Claude API offer anything built in?**

Yes, cache diagnostics, which needs no payload logging. Include a `diagnostics` object on every request. On the first request, it looks like this:

```json
"diagnostics": {"previous_message_id": null}
```

On each later request, set `previous_message_id` to the `id` of the previous response. The response then carries its own `diagnostics` object, which names where the two requests diverged, and that localizes whatever is breaking the prompt cache. Cache diagnostics isn't available on every platform, so check yours first. Where it's missing, your original plan is the fallback: capture consecutive request payloads and diff them.